**Our MCP server sits on our internal network. Does it have to be somewhere public before Claude can use it?**

I assumed Claude could only talk to MCP servers hosted out in the open, but ours runs inside the company's private network. Is there a feature meant for this setup?

**Answer:** Yes, the feature for this setup is called MCP tunnels. MCP is the open standard that your server implements, and MCP tunnels connect Claude to MCP servers that run inside an organization's private network. A server on your internal network is the case they are built for. When you go looking for instructions, check the Claude Platform docs under "MCP tunnels", because the documentation moved there from the connectors area of the Claude apps docs.